Active sessions in Claude Managed Agents became reconfigurable in two respects on May 19, 2026. A developer could update the agent's MCP server configuration associated with the session, and could update its tool configuration as well. The change applied to a session that was already active, so these two kinds of settings were open to revision after the session had started.